"Don't be chatty. Don't announce things." Those were the rules a developer added to a photo-library organizer after its agent, running on Claude Opus 5, began describing each folder move in advance. The side panel is still wordier than photographers like.

Claude Opus 5 narrates readily during agentic work: it tends to announce what it is about to do, and its per-message output is often longer than prior models'. It benefits from explicit guidance on communicating with the user, and positive examples of the desired style tend to be more effective than instructions about what not to do. The developer should describe the cadence and shape of updates and show a sample:

```text
Post an update only when an album is finished, like this: "Lisbon trip sorted, 14 duplicates set aside."
```

The same lever works in reverse: to get more narration or another style, describe those updates and provide examples.